**How can I predict cache read and write token counts before sending a Claude API request that has both 1-hour and 5-minute breakpoints?**

Find three positions, each a token count in the prompt:

- `A`: the last cache hit, or 0 with no hits.
- `B`: the last 1-hour `cache_control` block after `A`, or `A` if there is none.
- `C`: the last `cache_control` block.

You pay cache reads for `A`, 1-hour writes for `B - A`, and 5-minute writes for `C - B`. With `A` = 6,000, `B` = 14,000 and `C` = 17,500, that means 6,000 read tokens, 8,000 1-hour write tokens and 3,500 5-minute write tokens. A `B` or `C` beyond `A` is necessarily a miss.

One exception affects `A`: a hit on an entry cached for 5 minutes doesn't count if a later 1-hour block misses.